**Code review: authorization discovery in an MCP client**

The submitted logic for a Model Context Protocol (MCP) client is shown here as pseudocode:

```
send MCP request without token
if response is 401:
    if WWW-Authenticate header is absent:
        abort
    GET the resource_metadata URL from the header
    GET /.well-known/oauth-authorization-server from the MCP server
```

The review measures it against SEP-985, the proposal from 2025-07-16 on OAuth 2.0 Protected Resource Metadata. That proposal is a Final, historical record, so the current MCP specification and changelog should be checked before merging.

**Aborting comes too early.** SEP-985 says clients MUST interpret the WWW-Authenticate header and fall back to probing for metadata if it is not present, while servers only SHOULD return it. With no header, the next step is `GET /.well-known/oauth-protected-resource`. Aborting, or using pre-configured values, belongs after that probe finds nothing.

**One branch is unhandled.** A header can arrive without the `resource_metadata` parameter, and that case takes the same fallback.

**The last request has the wrong target.** The MCP server is the resource server, and the metadata it returns contains the authorization server URL. The client should validate that metadata, build the authorization server metadata URL, and query the authorization server.

**The flow is unfinished.** The OAuth 2.1 flow, the token request and the authorized MCP request are missing.

Revised version:

```
send MCP request without token
if response is 401:
    if header includes resource_metadata:
        GET that URL
    else:
        GET /.well-known/oauth-protected-resource
        if not found: abort or use pre-configured values
    validate resource metadata, build authorization server metadata URL
    GET /.well-known/oauth-authorization-server from the authorization server
    run OAuth 2.1 authorization flow
    send token request, receive access token
    send MCP request with access token
```